**Q: Just checking my understanding: if the reviewers in the post-parity burndown end up on whatever model my session defaults to, that has to be recorded as a deviation?**

Correct. In Anthropic's Claude Code Migration Kit, the post-parity burndown prompt (`prompts/06-post-parity.md`) requires reviewers to run on the model filled into its `[reviewer model]` placeholder. That value comes from the Model plan, which was signed off at the feasibility gate. The prompt addresses the fallback case directly: "inheriting the session default is a deviation; log it." Reviewers are expected to use the model that the plan names, and if they inherit the session's default model instead, Claude is instructed to log that deviation.